How Microsoft Foundry is hosted affects which models offer adjustable token spending. The Azure-hosted option covers fewer models than the Anthropic-hosted one: Claude Haiku 5.5, three Sonnet versions (Claude Sonnet 5, 5.5 and 5.6) and three Opus versions (Claude Opus 4.8, 5 and 5.5). The Claude Fable and Claude Mythos families do not appear, and Managed Agents is not listed. On Microsoft Foundry (hosted on Azure), the adjustment is the effort parameter, sent in a Messages API request as `output_config.effort`.